Turning on adaptive thinking (Claude deciding for itself when and how much to reason) from Go takes two steps in the Anthropic SDK for the Claude API. First the variant is stored in a variable so that its address can be taken. Then that pointer goes into a union struct literal, which is assigned to `Thinking` in `MessageNewParams`.

```go
adaptive := anthropic.ThinkingConfigAdaptiveParam{Display: anthropic.ThinkingConfigAdaptiveDisplaySummarized}

// inside anthropic.MessageNewParams:
Thinking: anthropic.ThinkingConfigParamUnion{OfAdaptive: &adaptive},
```

The union is built by hand because the Go SDK ships no helper named `ThinkingConfigParamOfAdaptive`.